**Scope of an effort curve**

An effort curve records how quality and cost move across `output_config.effort` levels for a single workload on a single Claude model, and it holds no further than that. A model migration, a major prompt change or a shift in workload each calls for sweeping the levels again. To make that repeatable on the Claude API, the sample requests and the outcome check are preserved in the location that the report names.